**Q: What makes a safe name for a server in the MCP connector? I'm picking a naming convention before we adopt Claude Sonnet 5.6, and someone suggested host:port.**

Skip host:port. Claude Sonnet 5.6 returns a 400 error for a server name like `localhost:8080`, because the colon is an unsupported character.

Three kinds of names are rejected: an empty name, a name that is too long, and a name with an unsupported character. The 400 error itself gives the limits, so read its message if a name fails.

For a convention, use short names built only from ASCII letters, digits, hyphens and underscores. A name such as `example-mcp` fits that pattern, and existing names of that form work on Claude Sonnet 5.6 with no change.